**Q: Porting a support bot to Managed Agents. The old version lowered effort after the hard part of each ticket was solved. What's the equivalent?**

There is no turn-by-turn equivalent, because per-message effort is not available in Managed Agents. Per-message effort is the Messages API beta (`mid-conversation-output-config-2026-07-01`) that your old bot relied on: a `system` message with empty `content` and a new `output_config.effort` value, which changes the level for later turns.

Managed Agents handles effort at the session level instead. You override the agent's model settings, and that sets the effort for the session. For your bot, pick the level that suits the ticket when you set up its session. If the drop partway through a ticket is essential to the design, the Messages API is where that beta is offered, on select models.